**Q: I expect the report from the LSEG plugin's `/analyze-option-vol` to open with the surface table and save its conclusion for the end. Is that the layout?**

The order is the reverse. The `/analyze-option-vol` command in the LSEG Financial Analytics Plugin leads its report with the key vol finding, which is whether implied volatility is rich or cheap versus realized volatility. The surface summary comes after that, then the option pricing, then the detailed comparison. In terms of content, the synthesis step presents five things: a vol surface summary table, a Greeks table, an implied vs realized comparison, a vol regime assessment and strategy recommendations. A reader therefore sees the rich-or-cheap verdict first, with the supporting tables below it.